**Binder Gauntlet: a timeline of the first run**

Binder Gauntlet is a skill in Anthropic's `anthropics/life-sciences` marketplace for Claude Code. It is used to design and check de novo miniprotein binders. Route A of its guide runs Claude Code on a GPU machine that the user controls.

**Step 1, about 5 minutes: install and select.**

```
/plugin marketplace add anthropics/life-sciences
/plugin install binder-gauntlet@life-sciences
/status
/model <program model id>
```

`/status` confirms the organisation, and `/model` selects the model of the program under which the organisation is approved.

**Step 2, 10 to 20 minutes the first time: check the tools.** Create a working folder outside the repository that holds `target/`, `controls/` and `TOOLS.md`, the one-page file on how to call each tool. A pasted setup check asks Claude to list missing files, run `nvidia-smi` and each tool's smoke test one at a time, and show an OK/failed table. Most of the time goes to correcting `TOOLS.md`. Do not continue until every tool listed there has responded on the machine.

**Step 3, about an hour of session time on one local GPU: give the design brief.** The brief asks Claude first to choose and justify a binding site. The reference panel of known binders and non-binders then goes through exactly the candidate screen, with results in `controls/reference-points.md` as a yardstick for later numbers.

The guide says to use its prompts unchanged on this run and to bring nothing of your own. The sample target is the IgV domain of human PD-L1 (UniProt Q9NZQ7, residues 18–132), supplied with a small public reference panel and four Protein Data Bank entries. The guide calls PD-L1 a fair test of a setup and an easy case for the method, and it warns that your own targets will probably be harder.